A security analyst at a game studio has a ranked list of confirmed bugs and now needs proposed fixes for each, with a second opinion before any developer looks at them. The patch skill in Anthropic's defending-code-reference-harness repository is built for this step. It consumes the output of triage, the stage that deduplicates findings and ranks them by priority, and generates a candidate diff, a proposed code change, for each finding. An independent reviewer agent checks each diff. Anthropic's guide "Using LLMs to secure source code" (May 27, 2026), which covers securing code with Claude Opus, points to this skill for the patching step. The same guide notes that a human still needs to own each patch the model writes.